# Keeping related Cowork tasks together

An event planner named Wen pastes the same venue brief, links, and instructions into every Claude Cowork task about an upcoming conference. She asks her Team plan owner whether there is a switch for grouping the work. Their organization still shows Chat and Cowork as separate options.

Projects fit this need, and the owner has nothing to turn on. Projects let members keep related tasks together with their own files, links, instructions, and memory. On Team and Enterprise plans they're available to everyone who has Cowork, with no separate admin controls.

Where project data lives depends on the session type. For local sessions, in which Claude's work runs on the user's computer, project data is stored on that computer. For sessions in the cloud, which run on Anthropic's infrastructure, projects are saved with the member's Claude account.